Wen runs developer tooling at a publishing company and wants a record each time Claude Code changes a file. So far he has asked engineers to wire up his logging script themselves, with uneven results.

A hook in server-managed settings applies it across the organization. Hooks execute shell commands and use the same format there as in `settings.json`. An Owner or Primary Owner on a Claude for Teams or Claude for Enterprise plan saves this at **Organization settings > Claude Code > Managed settings**:

```json
{
  "hooks": {
    "PostToolUse": [
      {
        "matcher": "Edit|Write",
        "hooks": [
          { "type": "command", "command": "/usr/local/bin/audit-edit.sh" }
        ]
      }
    ]
  }
}
```

The `PostToolUse` event with the matcher `Edit|Write` runs the audit script after `Edit` and `Write` tool calls. Wen should warn the engineers about one step: because hooks execute shell commands, users approve them first when Claude Code asks for approval.